Viewing your profile information in Zoom has its own classic OAuth scope, tied to five APIs. Two of them list people connected to a user, namely List user assistants and List user schedulers. The other three are Get user permissions, Get a user's token and Get a user. The Zoom plugin in the anthropics/knowledge-work-plugins repository records the description "View your profile information" for this scope, which is `user_profile`.